**Is `Bash(git * main)` a safe Claude Code allow rule for "git operations on main"?**

It's broader than it looks. The `*` occupies the position of the subcommand, so it stands in for every git subcommand and for any option placed before one. The rule matches `git merge main` and `git push origin main`. It also matches `git -c core.fsmonitor=<script> diff main`, which matters because `-c` makes git run a program you name. A command such as `git log`, which doesn't end in `main`, falls outside the rule.

Claude Code warns at startup about allow rules like this one, where the `*` comes before the subcommand. Name the subcommand first, for example `Bash(git log *)`, to allow only `git log` commands.